**Q: Page 2 of a Claude Tag API list returns `400`. The cursor is copied correctly. All I did was flip `include_inherited`.**

That flip is the cause. When you page through a list in the Claude Tag API (in beta for Claude Enterprise organizations), the only thing that should change between requests is `page`, which carries the previous response's `next_page` cursor. The other query parameters have to stay as they were.

`include_inherited` selects stored or inherited values, and changing it partway through paging returns `400`. Choose its value before the first request and send that same value for every page. The parameter is spelled `includeInherited` in the Java and PHP SDKs and `IncludeInherited` in the C# and Go SDKs.